A market-research company has a chat interface and a long-running research agent. Both should carry Claude's reasoning from turn to turn, and the analysts want freedom to try any model that supports this, Mythos included. The architect needs a platform that serves both products with the full choice.

Two platforms do: the Claude API and Claude Models on Google Cloud (Anthropic managed). On each, preserved thinking, the feature that determines which returned thinking blocks from earlier turns a model can use, is available through both the Messages API and Managed Agents. All nine supported models are covered: Claude Fable 5.2, Claude Mythos 5.2, Claude Fable 5.1, Claude Mythos 5.1, Claude Opus 5.6, Claude Opus 5.5, Claude Sonnet 5.6, Claude Sonnet 5.5, and Claude Haiku 5.5.

The chat interface can call the Messages API and the agent can use Managed Agents, with the feature always on in both.